**Q: We're a small shop and don't have any schedule export to give Claude. What happens to the delivery date on the quote?**

Without a planning or schedule export, the quote-build skill in the Claude for Manufacturing plugin tells Claude to put a stated lead time on the quote with an explicit caveat. The skill's example reads:

> *"Lead time quoted at 8 weeks from receipt of order, based on the routing and normal material lead time. **This has not been checked against current shop load** — no schedule export was available. Confirm with scheduling before release."*

The omission must never be silent. According to the skill, a quote with no date caveat reads as a date that was checked, which is the wrong impression to leave with an estimator about to commit to a customer.